Sam, a data analyst, has a Mac with macOS 12 and Python 3.11 and wants an AI agent to work on its desktop. One prerequisite is still missing: a package manager that he has never installed. He wants to know why it is needed and how to get it.

The software he is setting up is MacOS-MCP, an MCP server in the Claude marketplace, and the package manager is UV. MacOS-MCP uses UV for running its package in a managed Python environment, and UV is one of its minimum requirements. The MacOS-MCP listing gives this installation command:

```
curl -LsSf https://astral.sh/uv/install.sh | sh
```

The command fetches the install script from astral.sh and pipes it to the shell. For detailed installation instructions, the listing sends readers to the UV documentation at https://docs.astral.sh/uv/.